Your words reach a Claude Managed Agents session wrapped in two layers when you use the `ant` CLI. The inner layer is a block with `type: text` and a `text` value. The outer one is an event of type `user.message`, whose `content` list contains the block. The whole object goes to `ant beta:sessions:events send` in its `--event` flag, next to the session's ID:

```bash
ant beta:sessions:events send \
  --session-id session_01JZCh78XvmxJjiXVy3oSi7K \
  --event '{type: user.message, content: [{type: text, text: "Name one drawback of dynamic typing."}]}'
```